**Q: I assumed that when an NDA clause is off-playbook, Anthropic's commercial-legal plugin just swaps in our standard wording for the whole clause. Is that how it works?**

No, the default runs the other way. The nda-review skill in the commercial-legal plugin (GitHub repository anthropics/claude-for-legal) tells Claude to edit at the smallest possible granularity. Claude is to choose the smallest edit that achieves the position in the team's playbook, meaning the team's recorded contract positions. The reasoning is that a redline, the marked-up draft sent back to the counterparty, is "a negotiation artifact, not a rewrite." A changed word or an inserted phrase is preferred wherever it gets the job done. For borderline cases the skill gives a short rule of thumb: "When in doubt, smaller."